Four deliverables accompany a request for board approval without a meeting: a complete consent draft that is ready for review and circulation, a checklist of signatories, review prompts headed "BEFORE CIRCULATING — check:", and a separate pre-execution note placed at the top of the draft. Together they make up Step 5, the output step, of `/written-consent`, the skill for drafting unanimous written consents in the corporate-legal plugin of Anthropic's claude-for-legal GitHub repository.